Ahead of a data migration, a CRM administrator is asked whether there is enough storage left and whether the day's allowances can absorb the load. He would like one call that reports all of it.

Salesforce's `GET /limits` endpoint does that. For each limit of the org (the company's Salesforce instance), it returns `{Max, Remaining}`, so the ceiling and the unused part appear together.

```
GET ${SALESFORCE_INSTANCE_URL}/services/data/v66.0/limits
Authorization: Bearer ${SALESFORCE_ACCESS_TOKEN}
```

The salesforce-api skill reference in Anthropic's claude-tag-plugins repository names these entries and notes that there are more: `DailyApiRequests`, `DailyBulkApiBatches`, `DailyBulkV2QueryJobs`, `DailyAsyncApexExecutions`, `DailyStreamingApiEvents`, `HourlyTimeBasedWorkflow`, `DataStorageMB`, `FileStorageMB`, `SingleEmail` and `MassEmail`.

For the migration, he reads `Remaining` under `DataStorageMB` and `FileStorageMB` for space, then under `DailyApiRequests` and `DailyBulkApiBatches` for the day's traffic.